**Q: Which values of `OTEL_LOGS_EXPORTER` will self-hosted Claude Managed Agents 0.20.0 boot with?**

Three: `otlp`, `console`, and `none`. Any other value keeps the 0.20.0 server from starting. The variable controls export of the server log, and leaving it unset is the recommended choice when you don't want that export.

This can catch people upgrading from 0.18.0. That release ignores `OTEL_LOGS_EXPORTER`, so an unsupported value may have been sitting in the environment with no effect, and it blocks startup once 0.20.0 reads it. If you fix it by choosing `otlp`, know that the log then goes to your OpenTelemetry collector and its lines can identify people.